Samuel builds tutoring software, and he wants every session of his agent to read skills from its own folder in S3. The session's ID does not exist yet when he writes his Terraform, so he cannot type it in.

The Anthropic Terraform provider's `anthropic_beta_bedrock_agent` resource, a Managed Agents agent on Amazon Bedrock, solves this with a template variable. In `skills.s3_mount.s3_uri`, which names the S3 folder to mount in the sandbox, a folder name can be `{session_id}`. Samuel sends those characters exactly as written, braces included, and does not substitute anything himself. When a session is created, the service replaces the variable with that session's own ID.

```terraform
skills = [{
  s3_mount = {
    s3_uri     = "s3://tutor-skills/sessions/{session_id}/"
    mount_path = "/mnt/skills"
    region     = "us-east-1"
  }
}]
```

The 1024-character limit on the URI applies once the ID is filled in.